**Can I close the connection as soon as a block is flagged incomplete?**

*My stream reader for Claude's Resumable Messages beta bails out at `"incomplete": true`, then has no way to resume.*

Keep reading, because the resumption token arrives after that flag. A stream that pauses inside a text block finishes with four events in order: `content_block_delta`, `content_block_stop` with `"incomplete": true`, `message_delta` and `message_stop`. The token is in `message_delta`, under `delta.stop_details.resumption`:

```sse
event: content_block_stop
data: {"type": "content_block_stop", "index": 1, "incomplete": true}

event: message_delta
data: {"type": "message_delta", "delta": {"stop_reason": "max_tokens", "stop_sequence": null, "stop_details": {"type": "max_tokens", "resumption": {"type": "available", "token": "..."}}}, "usage": {"output_tokens": 32768}}

event: message_stop
data: {"type": "message_stop"}
```

By leaving at the first of these events, your reader misses the token in the second.